The system prompt of a coding agent for mobile-game studios says, "Hand off work to helper agents whenever it's useful." After adopting Claude Fable 5.2, the team notices sessions spawning many helpers, and finance asks where the spend is going.

Those helpers are subagents, and the amount of work Claude Fable 5.2 passes to them is shaped by the harness (the code and prompts surrounding the model) and by the tasks it receives. Inside an agentic coding product whose prompts encourage delegation, the model delegates readily. Subagent usage can make up a large share of a session's cost. The team should measure subagent spend separately from the main agent's, then revisit that open invitation and set expectations for when delegation is wanted. Another product with different prompts and tasks may see a different amount of delegation.